**Sorbet `T.*` helpers in the Anthropic Ruby SDK**

Sorbet's `T.*` helpers belong only in the `rbi/` directory of the Anthropic Ruby SDK. The reason is that the `anthropic` gem does not load `sorbet-runtime`. As a result, these helpers are unsafe in `lib/`, `examples/` or `test/`:

```ruby
T.must
T.cast
T.let
T.unsafe
```

Placed in any of those three directories, they type-check without complaint and then raise `NameError` once the code runs. The repository's CLAUDE.md contributor guide states this rule as part of its notes on type safety.